A nightly export job that copies each team's Claude Code configuration into a Git repository crashed on one group. Amara, who maintains it, finds that the call succeeded but the part her code expected to loop over came back as `null`.

The job uses Get RBAC Group Claude Code Managed Settings (`GET /v1/organizations/claude_code/managed_settings/rbac_groups/{rbac_group_id}`) from the Claude Code Managed Settings API, which is in beta and available to Claude Enterprise organizations only. In the `BetaClaudeCodeRBACGroupManagedSettings` object it returns, `settings` is normally the RBAC Group's settings document as a map:

```json
"settings": {
  "foo": "bar"
}
```

The field is `null` if the document can no longer be read. Replacing the settings document fixes this. Amara makes two changes: the export now checks for `null` before reading keys, and it reports the affected `rbac_group_id` so that an administrator can replace that group's document.